The issue tracker at https://github.com/anthropics/terraform-provider-anthropic/issues is where bug reports for the Anthropic Terraform provider (in beta) go. A report should quote the request ID. The provider prints that ID whenever the API returns an error, alongside the error's message, the error's type, and the endpoint, so the ID can be copied from the error output into the issue.